**Local Recording in the Zoom Meeting SDK for Windows**

The partner-built Zoom plugin in Anthropic's knowledge-work-plugins repository includes a meeting-sdk skill, and that skill contains a guide to local recording on Windows. The guide states that the Zoom Meeting SDK offers local recording through an interface named `IMeetingRecordingController`. A local recording writes the meeting's video and audio to the local disk as MP4 files.

The guide sets this apart from two other kinds of recording. Cloud recording is saved to Zoom's cloud storage instead of the local disk. Raw recording gives an app direct access to raw frames.

An app reaches the recording controller through the meeting service. Calling `GetMeetingRecordingController()` on `IMeetingService` returns the `IMeetingRecordingController`, and the guide draws the relationship this way:

```
IMeetingService
    └── GetMeetingRecordingController() → IMeetingRecordingController
                                              ├── SetEvent(IMeetingRecordingCtrlEvent*)
                                              ├── CanStartRecording(bool, unsigned int)
                                              ├── StartRecording(time_t&)
                                              ├── StopRecording()
                                              ├── RequestLocalRecordingPrivilege()
                                              └── IsSupportLocalRecording()
```

Six methods appear on the controller. `SetEvent` accepts a pointer to an `IMeetingRecordingCtrlEvent`, the listener interface through which recording events arrive. `IsSupportLocalRecording()` takes no arguments, while `CanStartRecording` takes a `bool` and an `unsigned int`. `StartRecording` takes a `time_t` by reference, and `StopRecording()` takes nothing. The remaining method, `RequestLocalRecordingPrivilege()`, also has no parameters and is the call an app makes to ask for the privilege to record locally.